`SKILL.md` sits at the root of a skill directory in an `ant apply` project (`ant` CLI 1.30.0 or later). Its frontmatter gives fields such as `name` and `description`, and the Markdown that follows holds the skill's instructions. This is `skills/pr-summary/SKILL.md`:

```markdown
---
name: pr-summary
description: Summarize a pull request's changes and risks in the team's review format.
---

# PR summary

List what changed, why, and anything a reviewer should look at closely, in three short sections.
```

A Claude API agent defined in `agents/` attaches the skill by listing `../skills/pr-summary` under `skills`.